`roles/claude.admin` is a role on Claude Models on Google Cloud (Anthropic managed) that includes the IAM permissions for Safety Cases. A caller of the beta Safety Cases API needs those permissions. They cover every workspace, so limit who gets them. Requests authenticate with Google Cloud credentials and go to the base URL without the workspace, with the API's path appended to it, for example `/v1/compliance/review/cases`.